Two questions land on a support engineer's desk at a market-research firm. Why can an analyst no longer get the output of an old bulk Claude job? And did someone stop a different job on purpose? The team has been searching chat history for clues.

Both answers sit in the batch object of the beta Message Batches API, the `BetaMessageBatch` shape that `POST /v1/messages/batches` returns. Its `archived_at` field, an RFC 3339 datetime or null, gives the time at which the batch was archived and its results became unavailable. A value there explains the missing output. The `cancel_initiated_at` field, also an RFC 3339 datetime or null, gives the time at which cancellation was initiated and is specified only if that happened. A null in `cancel_initiated_at` means no cancellation was started. The field marks the start of cancellation; the end of processing is recorded separately in `ended_at`.